**Surely each kind of Inference hooks check has its own circuit breaker? I'm about to turn on file checks and figured the worst case is losing file scanning.**

The worst case is larger than that. In Inference hooks for Claude Enterprise, a single circuit breaker stops enforcement after sustained failures attributable to your AI security server. Failed file checks (a beta feature) count toward the same breaker as failed prompt checks and failed tool call checks. Once it trips, checks of every kind stop. A server that handles prompts correctly but keeps failing on uploads can therefore take prompt and tool call inspection down with it, and your **Failure handling** choice then applies to every inspected request.